**Starting with computer use without building the infrastructure**

Developers who want to try having Claude operate a computer interface can skip writing their own system for executing mouse and keyboard actions. Anthropic supplies one that takes care of the complex parts, and a complete guide explains how to set it up. Both the guide and this computer use reference implementation are on GitHub, in the Anthropic quickstarts repository.